**Mapping `jj` to Escape in Claude Code**

*My fingers have typed `jj` to leave INSERT mode for years. I assumed I'd add it to `~/.claude/keybindings.json` in Claude Code, but I can't work out what to write there.*

The keybindings file is the wrong place, because Claude Code does not let you remap vim keys through it. That file governs component-level actions such as submitting a message or toggling todos, whereas vim mode handles modes, motions and cursor movement in the text input independently.

Use the `vimInsertModeRemaps` setting instead. It lets you map a two-key INSERT-mode sequence, `jj` for example, to Escape. Vim mode itself is turned on with the Editor mode setting in `/config`.